**When pip and python point to different environments**

Packages installed into one Python environment are not available to an agent run from another. In anthropics/agent-sdk-workshop, that mismatch, or skipping installation altogether, leaves the Claude Agent SDK unavailable and produces "No module named 'claude_agent_sdk'". To spot a mismatch, look at the output of `which python` next to that of `which pip`. Once the intended `conda`, `pyenv` or virtualenv environment is active, run `pip install -r requirements.txt` again.